**Can I let my Managed Agents agent fetch pages from a docs site with `web_fetch` while keeping that host closed to the sandbox itself?**

Not through `allowed_hosts`. In a Claude Managed Agents (beta) cloud environment with `limited` networking, that one list governs both the sandbox and the `web_search` and `web_fetch` tools, although the tools run on Anthropic's servers. Add the docs host for fetching and the sandbox can reach it too.

Leave it off, and `web_fetch` hands the agent an error result for URLs on that host, while `web_search` drops results from it. With an empty list, neither tool returns any page or search result. The `allow_package_managers` and `allow_mcp_servers` flags won't help, since they add no hosts for these two tools.